To find where the HIPAA and zero data retention (ZDR) statuses of Claude Managed Agents (beta) take effect, look at the API paths they cover. Managed Agents is ineligible for HIPAA, and it is ineligible for ZDR other than for self-hosted Managed Agents under Legacy ZDR. These statuses apply to three endpoints:

```
/v1/agents
/v1/sessions
/v1/environments
```